**Our team ships in both Python and TypeScript. How do the runner calls for browser plus computer toolsets line up side by side?**

They differ only in naming. Both use the beta tool runner with streaming on, and both set the eager option so that a call can start before the response ends. `browser` and `desktop` are your toolset instances, and `messages` holds the task.

```python
runner = client.beta.messages.tool_runner(
    model="claude-opus-5-6",
    max_tokens=1024,
    tools=[browser, desktop],
    messages=messages,
    stream=True,
    run_tools_eagerly=True,
)
for stream in runner:
    print(stream.get_final_message())
```

```typescript
const runner = client.beta.messages.toolRunner({
  model: "claude-opus-5-6",
  max_tokens: 1024,
  tools: [browser, desktop],
  messages,
  stream: true,
  runToolsEagerly: true
});
for await (const stream of runner) {
  console.log(await stream.finalMessage());
}
```

Python reads each result with `stream.get_final_message()`, while TypeScript awaits `stream.finalMessage()`. Note that `max_tokens` keeps its underscore in TypeScript.